# Advolve: An AI-Native Advertising Platform Built Around Claude

Advolve is a small B2B Service-as-a-Software company that automates the entire digital customer acquisition process. Claude, accessed through the Claude Platform, is the central orchestrator of Advolve's AI platform, meaning the component that coordinates the rest of the system. Anthropic describes the arrangement in a customer case study, which does not name a specific Claude model version.

The design follows from how the company defines itself. Co-founder João Sobreira said, "Our company is AI-native, so we built our entire system around having a trustworthy AI to handle all of the features we had in mind." The team had concluded that traditional digital marketing workflows, which span multiple platforms, creative assets and data streams, demanded a fundamentally new approach.

Creative production came first. By Sobreira's account, Advolve started with static creative assets and copywriting. It built an end-to-end system of AI agents that generate and evaluate each layer of an asset: the background, the art, the fonts and the copywriting. The agents base this work on data from successful past ads.

According to the case study, Claude's reasoning capabilities help Advolve in five areas:

1. End-to-end workflow automation across advertising platforms
2. Real-time data validation and process integrity checks
3. Dynamic budget allocation and optimization
4. Multi-platform content generation and deployment
5. Complex decision-making for campaign management

These areas reach well past the creative assets where Advolve began, covering data checks, spending and the running of campaigns.